# Exercises: predict the effect of each Claude text editor call

In these exercises you play the application that carries out calls to Claude's text editor tool (`str_replace_based_edit_tool`, supplied through the Messages API). Each problem shows the `input` object of a `tool_use` block, the content block in which Claude requests an operation. Assume that `primes.py` has 33 lines and that `src/` is a directory.

**Problems**

1. `{"command": "view", "path": "src/"}`
2. `{"command": "view", "path": "primes.py", "view_range": [24, -1]}`
3. The call below:

```json
{
  "command": "insert",
  "path": "primes.py",
  "insert_line": 0,
  "insert_text": "\"\"\"Module for working with prime numbers.\n...\"\"\"\n"
}
```

4. Problem 3 again, with `insert_line` changed to 1.
5. Your application returns files without line numbers. Which problems suffer?

**Answers**

1. List what the directory contains. The `view` command reads a file when `path` names a file and lists entries when it names a directory. A `view_range` would have no role here, since it applies to files only.
2. Return line 24 through line 33. The optional `view_range` holds two integers, a start line and an end line. Counting begins at 1, and -1 in the second position stands for the end of the file. Without the parameter, the whole file is read.
3. Write the module docstring above everything else, because 0 designates the start of the file.
4. The docstring now goes below the first line. Inserted text always comes after the line numbered in `insert_line`.
5. Problems 2 and 4 suffer, because they target specific lines. A prefix such as `19:` on each returned line is not required, yet successful use of `view_range` and `insert_line` relies on such numbers to reach the right section or position.